**Q: We're chasing slow responses in remote sessions. Does the Claude Agent SDK for TypeScript report any timing detail beyond an overall duration?**

It does. Version 0.3.260 added four fields to the success result message for remote-session latency breakdowns:

- `first_content_frame_ms`
- `first_stream_post_ms`
- `first_stream_post_ack_ms`
- `first_stream_post_wall_ms`

All four are optional, so your logging code should tolerate a result that lacks them. They were added to the success result message specifically, so that is the message to read them from. Version 0.3.277 of the Claude Agent SDK for TypeScript later added more optional remote-session latency fields to the same message: `first_text_post_ms`, `first_text_post_wall_ms`, `first_stream_post_queue_wait_ms` and `first_stream_post_queued_behind`.